**A colleague just posted "is this okay?" about a vendor contract in our channel. Does the commercial-legal plugin have something shorter than the memo?**

It does. The `vendor-agreement-review` skill in Anthropic's commercial-legal plugin defines a Slack-sized summary for exactly that question: two lines and a link. The template looks like this:

```
[Counterparty] [type] — NEEDS WORK. 1🔴 (uncapped liability §8.2), 2🟠. Full review: [link]. Needs [GC] approval.
```

It opens with the counterparty and the agreement type, followed by a verdict such as "NEEDS WORK". Issue counts come next, shown by severity color, here one red issue for uncapped liability and two orange ones. The summary finishes with a link to the full review and a statement of whose approval is needed.